**Briefing: Reddit Ads by Markifact**

Reddit Ads by Markifact is a plugin listed in the Claude marketplace. It lets a user create, manage and report on Reddit Ads while working in Claude. Markifact's listing attributes the plugin's capabilities to a component it calls the Reddit Ads MCP, and the capabilities below are Markifact's own description.

*Building.* According to Markifact, the Reddit Ads MCP builds campaigns, ad groups and individual ads. Four ad formats are named: image, video, carousel and text.

*Targeting.* The listing gives three things that the Reddit Ads MCP can target, which are communities, interests and keywords.

*Managing.* Budgets and audiences are the two items that Markifact says the Reddit Ads MCP manages.

*Reporting.* Markifact also states that the Reddit Ads MCP pulls reports, which corresponds to the third of the plugin's three stated purposes.

One condition is attached to this work. In the listing's words, "Every change waits for your approval." The rule is worded to cover all changes, with no category set apart, so a new campaign, a new carousel ad and an adjusted budget are each held until the user approves them.

In short, Markifact describes a Claude marketplace plugin whose scope runs from constructing Reddit ads through targeting and budget management to reports, and in which the user signs off on each change.